**A denial that doesn't bring auto mode closer to pausing**

Some denied actions in Claude Code leave the auto mode block counts untouched. Auto mode relies on a classifier model to judge actions, and a safety check outside auto mode can refuse the request that the classifier itself makes. The action is still blocked in that event, yet the denial adds nothing to the run of consecutive blocks or to the overall total. It is excluded from both repeated-block thresholds, the limit of 3 in a row and the limit of 20 in total.